Pattern 2 (REST API + WebSockets) in the Zoom plugin's guide "Retrieve Meeting Details and Subscribe to Events" opens with a one-time setup phase carried out in the Zoom Marketplace portal. The developer creates a Server-to-Server OAuth app, configures a WebSocket Event Subscription for events such as `meeting.started` and `meeting.ended`, and gets the subscription ID. The guide belongs to `partner-built/zoom-plugin` in the `anthropics/knowledge-work-plugins` repository on GitHub.